Two functions in a chess club's Python app look almost alike. One turns tournament reports into results using a Pydantic class, and the other builds a plain dictionary describing the standings table. On the Anthropic Python SDK v1.0, the first runs fine and the second crashes with a `TypeError`.

Both pass an `output_format` argument, and in v1.0 and later the outcome depends on its type. A Pydantic model given as `output_format=Model` to `parse()` or `stream()` works with no change and no beta header, because the SDK sends it as `output_config`. A schema dictionary given as `output_format={...}` raises the `TypeError`.

So the results function stays as it is. The standings function must pass its dictionary schema through `output_config`, since `output_config.format` is the Claude API's current place for a JSON outputs schema.